Whatever sits between self-hosted Claude Managed Agents and the model may turn away requests after an upgrade. From 0.16.0 or earlier, requests for 128,000 output tokens on `claude-opus-4-6` or `claude-opus-4-7` might be refused or throttled by Amazon Bedrock or a model gateway; give those models `max_tokens: 64000` under `models.settings`. From 0.17.0 or earlier, an inference provider, proxy, or model gateway that rejects compaction requests makes long sessions fail. Prevent that by pairing every model ID with 60% of its context window, as a token count, under `compaction.summary_triggers`.